A subtitle-cleanup service runs on Claude Platform on AWS. Film editors upload a transcript, press one button, and get corrected captions; only the developer writes the instructions. Seeing "Claude Platform" in the product name, he assumes the rule that lets him serve every customer under Enterprise Frontier Safeguards (EFS) covers his setup.

That rule is stated for EFS on Claude Platform, where a non-promptable offering (one that reliably limits Claude's instructions, output, or both) can serve all its end customers, and only those who store their own safety data and review their own Safety Cases have to be eligible. Claude Platform on AWS is grouped differently: it counts as a cloud platform. For EFS on a cloud platform, he should start with the requirements for each kind of offering to learn which end customers have to be eligible.